**Two tools, two streams: a custom function compared with web search**

Anthropic's Messages API streaming examples include two weather questions. One gives `claude-opus-5` a custom tool named `get_weather`, and the other gives `claude-opus-5-6` the web search tool. Both set up a stream of server-sent events, and the table shows where the streams diverge.

| | Custom `get_weather` | Web search |
|---|---|---|
| Definition fields | `name`, `description`, `input_schema` | `type`, `name`, `max_uses` |
| Block type of the call | `tool_use` | `server_tool_use` |
| Sample call `id` | `toolu_01T1x1fJ34qAmk2tNTrN7Up6` | `srvtoolu_014hJH82Qum7Td6UV8gDXThB` |
| Result block in the same stream | none | `web_search_tool_result` |
| Final `stop_reason` | `"tool_use"` | `"end_turn"` |

The web search definition is short, and it has no schema:

```python
{"type": "web_search_20250305", "name": "web_search", "max_uses": 5}
```

The last two rows matter most to client code. The `get_weather` stream closes right after the call block. The web search stream carries the call, the results and Claude's finished answer between one `message_start` and one `message_stop`. Its result block points back to the call: the `tool_use_id` field repeats the `srvtoolu_` value from the block named `web_search`.

One mechanism is shared. In both streams the call block opens with `"input":{}`, and the arguments follow as `input_json_delta` deltas, each holding a `partial_json` fragment. For web search the first fragment is an empty string and later ones split words, as `" NY"` followed by `"C to"` does. Joined in order, they read `{"query": "weather NYC today"}`. A parser that accumulates `partial_json` therefore handles both tools, provided it recognizes both block types.